Chloe has just joined a startup and can pull its private `github.com` repository on her laptop. She expects that to be enough for a cloud review of a colleague's pull request, but her local checkout isn't what the review uses.

In PR mode of ultrareview, the Claude Code research preview run as `/code-review ultra 1234`, the cloud sandbox clones the pull request from `github.com` instead of uploading the working tree. The clone uses the GitHub account connected to her Claude account, so that GitHub account needs read access to the repository.

To connect her GitHub CLI login to her Claude account, Chloe runs this in Claude Code:

```text
/web-setup
```

If she has both a personal and a work GitHub account, the connected one has to be an account that can read the startup's repository.